**The `match` block and the cluster-wide wildcard**

The `match` block of a Workload Identity Federation (WIF) rule sets which identity tokens can be exchanged for Claude API access. Kubernetes tokens carry a `sub` claim shaped like `system:serviceaccount:<namespace>:<service-account>`, and a trailing `*` in `subject_prefix` makes the comparison a prefix match. The value below therefore fits every service account in the cluster, and any pod can obtain a federated Anthropic token.

```json
"subject_prefix": "system:serviceaccount:*"
```

Lock `match` to the narrowest scope that fits the use case.